**Q: After new generated code landed in anthropic-sdk-python, `test_message_delta_fields_are_all_accumulated` started failing, and I hadn't touched it. What is that test for?**

It is a tripwire: a test that fails when codegen, the generator that produces most of the SDK from the OpenAPI spec, adds something the streaming accumulator misses. The `TRACKS_TOOL_INPUT` exhaustiveness test does the same job. A failure after regeneration points to something new that the accumulator doesn't handle yet.

The repository's CLAUDE.md contributor guide asks you to keep both the beta and the stable versions of these tests passing. It counts hand-listing fields with no tripwire as a common mistake, so any new hand-written list should come with a tripwire of its own.